Marek, a freelance developer, has written a fix that he wants to send to the Model Context Protocol (MCP) project. He hesitates, because another project once asked him to sign over ownership of his work before it would accept a patch.

MCP does not ask for that. Participants in the project acknowledge that the copyright in every new contribution stays with its copyright holder, as an independent work of authorship. Neither a contributor nor any other copyright holder will be required to assign copyright to the project. Marek can therefore open his pull request and remain the owner of what he wrote.

Ownership and licensing are separate questions. His code contribution still has to be made under the Apache License, Version 2.0, unless the MCP Core Maintainers approve a different open license as an exception.